Duplicate shipping labels keep coming out of the printer at a small ceramics shop. The packing assistant's agent asks the shop's own code to print them, and after each dropped connection that code walks through everything that happened earlier and carries out every request again.

Reading history is the right way to recover a Claude Managed Agents session, since the event stream has no replay. But the history from `client.beta.sessions.events.list(session.id)` in the TypeScript SDK includes tool calls that were already dealt with. Sort them into three groups:

- A call that already has a result: don't start it.
- A call that the client's own record shows it started: don't start it again.
- The remaining calls: answer them.

The second group requires the shop's code to keep its own record of started calls. Async tools have reconnection guidance of their own, which applies when a session uses them.